Every evening Luis leaves a Claude Code migration running on his desktop, then walks back from the kitchen each time it might need an answer. He would rather reply from his phone.

Claude Code Remote Control is best for steering in-progress work from another device. Claude keeps running on his machine, in the CLI, Desktop, or VS Code, while he starts or drives the session from claude.ai/code or the Claude mobile app. To set it up, he runs either of these:

```
claude remote-control
```

```
/remote-control
```

Remote Control is available on Pro, Max, Ultra, Team, and Enterprise plans and doesn't support API keys; on Team and Enterprise, an Owner must first enable it in Claude Code admin settings. The desktop has to stay on and the `claude` process has to keep running.